A risk profile inferred from a household's holdings has no place in an advisor's review prep under Anthropic's Claude for Financial Advisors plugin. If tenure, last review date or risk profile came back from no connected system, the row shows "— pending [connector]" instead. That rule governs Client Snapshot, which lists household, assets under management (AUM), tenure and risk profile. Concerns, sentiment, life events, upcoming birthdays, anniversaries and milestones, and proactive talking points go in Relationship Signals, each with a citation to its origin. Both belong to the doc built by the `/pre-meeting` skill.